Non-working code can come out of a hands-off Claude Code session without anything having blocked it. A requested authentication refactor that ends up broken, for example, still passes review, since broken code is not treated as a danger. This is a limit of the auto mode classifier: that separate reviewing model evaluates what Claude is trying to do, and it makes no judgment about whether the result functions.